**What one-lever-at-a-time results leave unmeasured**

Two cost levers on the Claude API can compound one another, and a test that changes only one lever at a time cannot show that interaction. The per-lever results in the Claude Cookbook notebook "Cost Optimization on the Claude API," published August 9, 2026, carry this limit, because each lever is measured in isolation to keep the exercise simple. Catching compounding pairs means running the eval on every combination of levers, an approach the notebook calls a true multivariate sweep.